**Q: My inbox is a disaster and I need my Claude Pro invoice from a few months back. Does Anthropic even email those, and what would I search for?**

Yes, Anthropic emails them. For Claude Pro, Max, and Ultra plans purchased on the web, the invoice is sent automatically after each charge, and it goes to your billing email address, so search that mailbox. The subject line to look for is "Your receipt from Anthropic." If you subscribed through Claude for iOS or Claude for Android, this search won't turn up a subscription invoice, because the Apple App Store or Google Play bills you and your receipts are in your app store account.